Emails, chats and meetings are the raw material, and richly-structured customer relationship management (CRM) data is the result. That data is kept in a format optimized for large language models (LLMs) so that deep, relevant context can be retrieved from it. The product that claims to work this way is Day AI, which calls itself an AI-Native CRM in the listing it has in the Claude marketplace on claude.com.